Gmail, Outlook, Exchange, iCloud, Yahoo and IMAP accounts can all be opened to Claude through a single plugin, provided they are Spark email accounts. These six are named as examples, since the offer covers any Spark email account. The plugin that provides this access is Spark, listed in the Claude marketplace as a way to connect Claude to a user's inbox.